**Long-edge and visual-token limits, old and new**

Two limits apply to each image sent to a model: the pixel length of its long edge and the number of visual tokens.

| Model | Long edge | Visual tokens |
| --- | --- | --- |
| Claude Sonnet 5.6 | 2,576 pixels | 4,784 |
| Claude Sonnet 4.6, 4.5 and 4; Claude Haiku 4.5 | 1,568 pixels | 1,568 |

Higher ceilings mean that big images cost more. On Claude Sonnet 5.6, an image of 2,000×1,500 pixels takes about 2.5 times the tokens that it took on those older models.